**Self-test: preserved thinking with Claude Fable 5.1**

Each exercise concerns a Claude API conversation on Claude Fable 5.1 that replays `thinking` blocks. The prefix check invalidates a block when the conversation before it has changed.

**1. A log shows `pattern=tool_schema_changed`. A teammate concludes that someone altered an `input_schema`. Is that certain?**
No. A description edit and a schema edit are both reported under that word, so the pattern alone cannot separate them.

**2. A plain tool is deleted from the list at turn 12. Which pattern appears, and is the damage smaller than for an edited tool?**
The pattern is `tool_set_changed`, which covers adding or removing a plain tool. The damage is the same as with `tool_schema_changed`: thinking blocks from before the change become invalid.

**3. A tool is declared with `defer_loading: true`. Is it permanently exempt from the tool comparison?**
It is not. It stays outside the comparison only up to the point where something references it.

**4. A non-Claude model answers turn 5. Under what conditions does Claude's thinking from turns 1 to 4 survive?**
The answer must be appended after the existing history as an ordinary assistant message, holding `text` and `tool_use` content and no `thinking` blocks, and all earlier content must remain as it was.

**5. Those conditions were met, and Claude Fable 5.1 thinks again at turn 6. Does the outside turn spoil that new block?**
No. Claude Fable 5.1 thinking minted after a non-Claude turn added in this way stays valid.